**Catching overconfident severity ratings cheaply**

Overconfidence in how serious a bug is can be caught at low cost by having a second pass rate severity on its own, without taking over the first pass's scores. The Claude Cookbook vulnerability detection agent applies this design on purpose between two of its Claude Agent SDK `query()` calls in Python. Severity scores from the bug-finding agent are not inherited, and the later call rates each finding by its reachability across the threat model's trust boundaries. That independent second pass is the triage step.